The lockfile `claude-lock.json` belongs beside the Claude Managed Agents definition files and is committed along with them in a repository. Without it, the next `ant apply` creates duplicates. It serves the `ant` CLI, not the running app. The IDs that the app needs are copied once into config or environment variables, read from entries keyed by the path that the plan printed:

```
resources["./agents/<name>.md"].id
```

The agent and environment IDs are copied this way, plus the deployment ID when the agent is scheduled.